Luis supports an accounting team and wants to learn whether people pull in connected tools while working with Claude in Excel, compared with Outlook. List User Activity (`GET /v1/organizations/analytics/users`) reports Office Agent activity under `office_metrics`, with one object each for `excel`, `outlook`, `powerpoint` and `word`. It is available on Claude Enterprise plans with an API key carrying the `read:analytics` scope.

Each product object has six fields: `connectors_used_count` (MCP connector invocations), `distinct_connectors_used_count`, `distinct_session_count`, `distinct_skills_used_count`, `message_count` and `skills_used_count` (skill invocations). Luis would read `office_metrics.excel.connectors_used_count` for volume. The distinct connector and session counts are approximate, with typical error under 2%, when he queries a range with `starting_date` and `ending_date`, and they are null on aggregated rows where they cannot be computed.